Every night, a university IT administrator wants accounts for new staff configured and a usage report produced, the same way each time. A colleague suggests letting an AI agent handle all of it through MCP tools.

The partner-built Zoom plugin for Claude addresses this in the "API vs MCP Routing Matrix (Hard Stop)" of its `zoom-general` skill. Deterministic backend automation, account and user configuration, reporting and scheduled jobs all go to `zoom-rest-api`. The stated reason is "Explicit request/response control and repeatable behavior". The matrix reserves `zoom-mcp` for work where an agent picks tools dynamically, and a guardrail warns directly against replacing deterministic backend APIs with MCP-only routing. The administrator's nightly job is scheduled, involves configuration and produces reports, so it belongs on the REST path.